**A conversation about giving Claude two places to run code**

*Two engineers discuss an assistant built on the Claude API with `claude-opus-5-6`.*

**Junior:** We already give Claude a bash tool on the user's laptop. If I add the code execution tool, is that the same shell?

**Senior:** No. Code execution runs in Anthropic's sandboxed container. Our bash tool is client-provided, so it runs in an environment we control. A custom REPL would be on our side too. Files, variables and state stay where they were created.

**Junior:** Does Claude keep the two apart?

**Senior:** Not always. With both available, Claude models that support the tool, `claude-opus-5-6` included, can sometimes choose the wrong one or act as though the environments share state. The fix goes in the system prompt.

**Junior:** What should it say?

**Senior:** Four things. First, variables, files and state do not persist from one environment to the other. Second, `code_execution` is for general-purpose computation in Anthropic's sandbox. Third, client tools such as bash are the ones to use for the user's local system, files or data. Fourth, a result needed in the other environment has to be written explicitly into the later tool call.

**Junior:** Suppose I skip code execution and only add web search. Then there's just our shell?

**Senior:** That is the case where the instructions matter especially. Web search and web fetch enable code execution automatically. An app with a client-side shell tool that adds either one ends up with a second execution environment, even though nobody listed `code_execution` in the request. Claude has to tell that sandbox apart from our shell, so we write the four points either way.